`name` and `description` are the arguments passed to `client.beta.memory_stores.create` in the Python SDK to make a memory store, the public beta collection of text documents that persists across Claude Managed Agents sessions. The returned object's `id` starts with `memstore_`. The `description` is passed to the agent so it knows what the store contains, which is why it should be written for the model, not for humans.

```python
store = client.beta.memory_stores.create(
    name="User Preferences",
    description="Per-user preferences and project context.",
)
print(store.id)  # memstore_01Hx...
```